Building a grocery ordering server, Tomás wants a cart to persist across several tool calls. He has spent an afternoon looking for a special data type or message field in the Model Context Protocol (MCP) meant for carrying the cart's reference.

SEP-2567 (created 2026-03-11, status Final) defines no such thing, and the omission is deliberate. It describes explicit state handles, which are server-minted IDs that the model carries through later calls, as a tool-design pattern with no schema or wire format. On the wire, a handle such as `basket_id` is an ordinary string.

Tomás exposes one tool that returns a `basket_id` and others that take it as a parameter:

```text
create_basket()
add_item(basket_id, ...)
```

Since the protocol has no handle concept to enforce against, protection falls to his server. For an authenticated server, the guidance is to validate `(handle, auth_context)` on every call.